**When "overloaded" follows your own bursts**

A freight broker parses shipment emails into JSON with Claude Opus 5.6 on Vertex AI, using a single JSON output schema that fixes the fields of every reply. The developer notices that 529 errors arrive whenever the parser drains a full inbox at top speed, and doubts that general demand is the reason.

On Amazon Bedrock and Vertex AI, a 529 from Claude Opus 5.6 or Claude Sonnet 5.6 can have a second meaning: the organization has used up its share of time to compile JSON output schemas. The error code is `schema_compilation_rate_limit_exceeded`, and the Claude API reports the same condition as a 429.

Having only one schema does not clear the broker of suspicion. On those two platforms the error is more likely even with one schema, so the fix is to send requests more slowly and retry the failed ones later.